# Modeling exercise: from a free-form hash to a Ruby output class

**Situation.** A plant nursery wants Claude Opus 5.6 to read supplier descriptions and return care details. The first sketch is a name plus an open hash called `details`, holding whatever attributes turn up.

**Why the sketch needs revising.** JSON outputs on the Claude API fill in the keys that a schema lists. A hash is a map type, and maps, dictionaries and record types list no keys at all. The fix is to decide which attributes matter and name each one.

**Revised model in the Claude Ruby SDK.**

```ruby
client = Anthropic::Client.new

class PlantCare < Anthropic::BaseModel
  required :name, String
  required :light, String
  required :watering, String
  required :frost_hardy, Anthropic::Boolean
end

message = client.messages.create(
  model: Anthropic::Model::CLAUDE_OPUS_5_6,
  max_tokens: 1024,
  messages: [{
    role: "user",
    content: "Extract care details: English lavender, full sun, water sparingly, survives frost."
  }],
  output_config: { format: PlantCare }
)

puts message.parsed_output
```

**Reading the solution.** The class extends `Anthropic::BaseModel`, and each `required` line pairs a key with a type. Text fields use `String`, while the yes-or-no field uses `Anthropic::Boolean`. Passing the class as `output_config: { format: PlantCare }` is all the schema work there is: the SDK derives the JSON schema, transforms it, and stores a typed Ruby object in `parsed_output`.

**A follow-up question.** Should the nursery add every conceivable attribute as a field? Two limits argue for restraint. Structured outputs support standard JSON Schema only inside the platform's JSON Schema limitations and complexity limits. The API also compiles a JSON output schema ahead of Claude's run, so a schema that grows large can add latency.